**Q: I've been maintaining a list of which Claude models live in which AWS regions so my Bedrock calls don't fail. It's tedious. Is there a better way?**

Use an inference profile and you can stop tracking that. On Amazon Bedrock, an inference profile solves the regional availability problem by routing your request automatically to a region where your chosen model is hosted. The profile knows the regions where the model is available, such as us-west-2 and us-east-2.

Routing works even when you connect from a different region. A request made from us-east-1 with an inference profile can be sent on by AWS to us-west-2, where the model exists.

Pass the profile ID where the model ID goes. In Python with boto3, for Claude Haiku 4.5:

```python
import boto3

client = boto3.client("bedrock-runtime", region_name="us-west-2")
user_message = {"role": "user", "content": [{"text": "What's 1+1?"}]}

response = client.converse(
    modelId="us.anthropic.claude-haiku-4-5-20251001-v1:0",
    messages=[user_message]
)
```